**Scheduling Claude Code work that runs while your computer is off**

*I want a nightly job that runs with my laptop shut down. It'll still see my working directory, right?*

The first half works and the second doesn't. A Claude Code cloud scheduled task runs in the cloud, Anthropic-managed by default. It requires neither a powered-on machine nor an open session, and it persists across restarts. It has no access to your local files, though: it works from a fresh clone.

Three other properties matter when you plan the job. The minimum interval is 1 hour. MCP servers come from connectors that are configured per task. Permission prompts use Auto mode by default.

If the job needs local files, use a Desktop scheduled task, which requires your machine to be on.